A research lab keeps its simulation code in a second GitHub organization, separate from the main one. When a scientist asks Claude in Slack to read a file from it, Claude says the repository isn't available. Nadia, the administrator, opens `claude.ai/admin-settings/source-control` and doesn't see that organization anywhere in the **GitHub** section.

Claude Tag reaches github.com repositories through a GitHub App installation, whose repository selection is upstream of any grant in Claude. When the organization that owns a repository isn't listed at all, the fix is to install the app. Nadia uses the **Add organization** button beside the **GitHub** heading. Until a GitHub account is connected, that same button reads **Connect**.

The organization should then show **Connected**. The repository must also be granted to the scientist's channel. This install doesn't cover GitHub Enterprise Server repositories.